Any process with network access to the proxy of a Claude Enterprise MCP tunnel also gets access to the MCP servers behind it, since the proxy doesn't authenticate whoever calls it. On a Helm deployment, the chart's NetworkPolicy is what shuts off ingress to the pods. That policy takes effect only when the Kubernetes cluster's network plugin enforces it, so confirm enforcement on your cluster.